**`command` sources for Claude Code plugin marketplaces**

A `command` source is a kind of plugin marketplace source added in Claude Code 2.1.229. With it, a local command, such as one from an IDE, prints the plugin directory. Claude Code re-resolves that directory each session and applies it without a restart. One mode makes Claude Code use the printed directory in place:

```
mode: "link"
```